**Q: Our Claude Opus 5.5 batch pipeline sends the `output-300k-2026-03-24` header. Can we count on 300k output after switching to Claude Mythos 5.2?**

Don't count on it, because Claude Mythos 5.2 is not among the models listed for that beta header. On the Message Batches API, `output-300k-2026-03-24` allows up to 300k output tokens for Claude Opus 5.5, Claude Opus 5, Claude Sonnet 5.5, Claude Sonnet 5, Claude Haiku 5.5, Claude Opus 4.8, Claude Opus 4.7, Claude Opus 4.6 and Claude Sonnet 4.6.

The published max output of Claude Mythos 5.2 is 128K tokens, and that number is the synchronous Messages API limit. If single responses in your pipeline run longer than 128K tokens, keep those jobs on one of the listed models, using the Message Batches API and the beta header.